**Name of the mid-stream error variant?**

*Writing error handling for the Claude API Rust SDK. Stream from `create_stream()` is already running, then the API reports an error. Which variant, and can I inspect it?*

The variant is `anthropic::StreamError::Event`. That is how the Rust SDK surfaces an API error that occurs in the middle of a stream, and it has a `kind()` method that you can call. The situation it covers is a stream already in progress, like this one:

```rust
let mut stream = client.messages().create_stream(params).accumulate().await?;
while let Some(event) = stream.try_next().await? {
    // handle the event
}
```

Plan your handling around one warning: the SDK doesn't retry a stream after it starts, so what happens after this error is up to your code.